Who renews what? A municipal waste-collection vendor is filling in an operations calendar for Claude's link to its private truck-routing server, and the certificate row has no owner yet.

MCP tunnels on Claude Platform (research preview) connect a workspace to private Model Context Protocol (MCP) servers, and they divide certificate work between two parties. Anthropic validates your CA certificate before connecting to your proxy, the routing component that runs in your network and terminates inner TLS. No connection to a tunnel happens until a CA certificate is registered.

The server certificate is your organization's. The vendor manages it and has to renew it before it expires, so the calendar row gets a name from the vendor's own team and a date ahead of expiry. Securing the TLS private keys is also on the vendor's side of the split.